**Runbook: moving from an expired workspace key to an organization-scoped key on the Claude API**

*Situation.* A service's requests to Claude began returning a 401 `authentication_error`. The service authenticates with a Developer API key, a secret created in the Claude Console, and that key had an expiration date.

*Confirm the cause.* Look at the expiration in the Console's API keys table, or read the key's `expires_at` from the Admin API using List API Keys or Retrieve API Key. The advance email from Anthropic goes to the key's creator, for keys lasting at least 3 days, so the on-call engineer may not have seen it.

*Replace the key.* An expired key can't be reactivated and can only be deleted, so a new key is required. The old one here was a legacy workspace key: it acted as no one, worked only in the workspace where it was created, and would have ended when that workspace was archived. Personal keys and service account keys are the types for new integrations, because each is tied to an identity and ends with its owner.

*Name the workspace.* The replacement is a service account key scoped to the organization. Such a key spans several workspaces, so each Claude API request identifies one with the `anthropic-workspace-id` header:

```http
POST /v1/messages
Authorization: Bearer YOUR_API_KEY
anthropic-version: 2026-10-21
anthropic-workspace-id: YOUR_WORKSPACE_ID
content-type: application/json
```

*Prevent a repeat.* Check `expires_at` on a schedule and rotate each key ahead of its date.